**Pod vanished after half an hour of no messages. Is everything that the agent wrote to `/workspace` lost?**

No. With the `cma-sandboxes` Helm chart, which runs one pod per session for self-hosted Claude Managed Agents (beta), the pod and the volume have different lifetimes. The pod stops once the session has been idle for the period in `sandbox.idleTimeout`, and that setting defaults to 30 minutes, which matches what you saw. The `/workspace` volume is kept until the session itself ends.

Send another message in the same session and a pod starts on that same volume, with the agent's `/workspace` files on it. The volume's guarantee stops at the end of the session, so don't rely on it after that point.